`OnlineMeetingTranscript.Read.All` is the Microsoft Graph scope that lets the local Microsoft 365 connector for Claude Desktop read meeting transcripts. It is optional, so the connector's standard read set does not include it, and it requires tenant-admin consent. Transcript requests return a permission error until it has been granted. Admin consent should be given in Microsoft Entra before the scope is added to the connector's `scope` field.